# Decision Guide: Which Appointment Booking for GoHighLevel Skill Fits a Request

The MakeBox plugin Appointment Booking for GoHighLevel, listed in the Claude marketplace, has eight skills: `block-time-off`, `book-appointment`, `confirm-visits`, `find-free-times`, `handle-no-shows`, `more-gohighlevel-tools`, `move-or-cancel-appointment` and `show-schedule`. The questions below point to four of them.

**Is the request about time that could be offered?** A user who asks about open slots, availability or the next opening needs `find-free-times`. It locates free appointment times in a GoHighLevel calendar and shapes them into an offer for a customer.

**Is it about time that should not be bookable?** Being away, a vacation, a holiday, closing or taking off time all call for `block-time-off`. After approval, it blocks hours or days so that nobody can book them. Changing or removing an existing block is also its job, likewise after approval.

**Does it concern people who did not come?** For no-shows and missed appointments, `handle-no-shows` lists the GoHighLevel customers who missed their appointment. It notes who came and who did not, then writes a message to rebook them.

**Does nothing fit?** The fallback is `more-gohighlevel-tools`, which reads or changes any part of GoHighLevel other than appointments and shows everything MakeBox can do there. Its description says to use it when no other installed skill fits, "always before the first tool call".

On plans, the plugin's listing states that a single MakeBox plan covers all the tools and all MakeBox plugins for GoHighLevel.